**Q: I'm assembling a Claude Code cheat sheet for our engineering wiki from notes I took a while back. Safe to publish as is?**

Check it first. Claude Code ships frequently, so anything in your notes that depends on a particular version should be verified against the documentation at code.claude.com/docs before you distribute it internally. That site covers `/init`, @-references, permission modes, skills, MCP and hooks. For targeted checks, built-in commands are at code.claude.com/docs/en/commands, permissions at code.claude.com/docs/en/permissions, skills at code.claude.com/docs/en/skills, and MCP connectors at code.claude.com/docs/en/mcp.